**The `effort 'xhigh' is not supported when thinking is disabled` error**

This 400 `invalid_request_error` comes from Claude models that limit effort while thinking is off. It applies when the thinking type is `"disabled"` or `"between_tools"` and `output_config.effort` is `xhigh` or `max`. For `xhigh`, the Claude API responds:

```text
output_config.effort 'xhigh' is not supported when thinking is disabled on this model. Use effort 'high' or below, or enable thinking.
```

Only some models have this limit.